**Which Activity fields line up with logs we already collect?**

*Our analysts live in Microsoft Sentinel. What in a Claude Compliance API activity can they join on?*

Five fields of the `Activity` object map to data in a SIEM (security information and event management system) such as Sentinel, Splunk, Datadog, or Cribl:

- `actor.user_id` joins to your identity provider's stable user identifier.
- `actor.email_address` joins to directory email when no stable ID is available.
- `actor.ip_address` joins to network, VPN, and endpoint logs.
- `actor.user_agent` joins to endpoint and device inventory and identifies the client app that made the request.
- `created_at` supports time-window correlation across any source.

Actor types differ in which of the `actor` fields they carry, so read the `actor.type` discriminator before attempting a join.